**The trade-off behind `clear_thinking_20251015`**

With `clear_thinking_20251015`, a developer decides how much of Claude's earlier reasoning stays in the conversation. The strategy acts on `thinking` blocks from previous assistant turns. Preserving more of them maintains reasoning continuity, while clearing them more aggressively frees context space. It is one of the server-side strategies of context editing on the Claude API, which is in beta and is turned on with the header `context-management-2025-06-27`.